**Q: Finance is asking whether Anthropic will invoice us separately if we use Claude through our Google Cloud project. Also, are my little setup tests free?**

For Claude Models on Google Cloud (Anthropic managed), billing runs through Google Cloud Marketplace. The charges show up on your Google Cloud bill, and Anthropic doesn't send an invoice of its own, so finance can look for the spending there.

Your tests are not free. Usage of the service is billed, and that includes whatever you use while working through setup, such as the first request you send from Python. Claude Code prompts that go through the project are billed too.